Disabling takes time to apply to a Claude customer-managed encryption key (CMEK), the key you hold in your own key management service. The same is true of revoking Anthropic's access to it. Up to 1 hour can pass before the change applies, and requests in flight during that hour might still succeed. After that, requests fail. Within about an hour of the key being disabled, Anthropic can no longer decrypt the data that the key protects.